Say an agent in a long Claude Managed Agents (beta) session has already completed 40 dynamic workflow runs. It can start another, because nothing limits the number of runs across a session's life. A different session with three working runs and seven idle ones can't, since idle runs still count as open. The constraint at work is the cap on runs open at once per session, which is 10 by default, set by the server and not configurable.